Claude Tag's Activity page is not a complete task log. It does not list every task that Claude Tag, Claude working in a team's Slack channels, carried out or who requested each one. That record is spread over several places, including the Slack thread where the work happened, the work itself (posts, commits, pull requests), and the audit log of each connected system. The Claude organization's own audit log does not fill the gap, since it covers admin changes and not tasks.